**The Postgres reference session store adapter**

The Postgres adapter is the Claude Agent SDK's reference `SessionStore` for a relational database or a document store. Its code is at `examples/session-stores/postgres` in the TypeScript SDK repository and `examples/session_stores/postgres_session_store.py` in the Python one. It stores one row or document per transcript entry, as JSON, and orders the entries by a key assigned on insert. Like the SDK's other reference adapters, it is unpublished example code that you copy and adapt.